**Q: When Claude drafts the next round of a document in Word, it can use earlier versions and email context, and I still review the result. Have I understood that properly?**

You have. Anthropic's Claude for legal teams page describes Claude for Microsoft 365 as pulling in three kinds of context: pleadings, prior versions, and Outlook context. With that material, Claude drafts the next turn of the document, and the draft is for the lawyer's review. Every change is tracked, which Anthropic says is for the audit trail. In a negotiation, for example, Claude would draw on the earlier versions and the Outlook context to prepare the next draft for you to check.